Pricing for Claude Haiku 5.5 depends on how long the prompt is, with rates in USD per million tokens. Prompts up to 100,000 tokens pay $0.10 for base input, $0.125 for 5-minute prompt cache writes, $0.20 for 1-hour prompt cache writes, $0.01 for cache hits and refreshes (reads of a cached prefix), and $0.50 for output. Prompts over 100,000 tokens pay $0.50, $0.625, $1, $0.05 and $2.50 for the same five items in the same order.